Moving from Amazon Bedrock to Claude Platform on AWS leaves AWS as the party that sends the invoice, but the billing channel is no longer a native AWS service. The new offering has its own pricing, which includes rates for Claude Consumption Units, and negotiated discounts or private offers from Bedrock do not carry over automatically. For managing the subscription and the billing after the move, the place to go is AWS Marketplace.